**Shortening a role name to fit three deployments**

A subtitle generator for short films runs as three IAM roles: `subtitler-prod`, `subtitler-staging` and `subtitler-dev`. To save setup time, the developer plans to describe them once with a pattern ending in `subtitler-*` so that all three can call the Claude API.

With Workload Identity Federation (WIF), an AWS workload exchanges a signed identity token for an Anthropic token, and a federation rule states which tokens match. The recommended layout is a distinct rule for each environment (production, staging and development) instead of one `subject_prefix` widened to cover them all. Each rule pins its own full role ARN with no trailing `*`:

```text
arn:aws:iam::123456789012:role/subtitler-prod
arn:aws:iam::123456789012:role/subtitler-staging
arn:aws:iam::123456789012:role/subtitler-dev
```

The shared pattern would be a prefix match, so any other role whose name starts with `subtitler-` would qualify as well. The same one-rule-per-environment layout applies to EKS pods.